**Questions and answers about working with Claude Tag**

Claude Tag is Anthropic's product for using Claude in chat tools like Slack. These answers rest on Anthropic's August 28, 2026 article about its employees' use of it.

**Does Claude take part only when someone tags it?**
No. Claude Tag can also follow conversations, using available context, its memory, and its standing instructions to decide when to participate.

**What had Anthropic's teams been using it for?**
Over the several months before the article, teams had used it to self-serve data analysis in shared channels, work through support tickets, and help find the root cause of tricky bugs.

**How quickly did a first draft arrive?**
When Hema Thanki of product marketing tagged @Claude to go through a Slack thread and produce the one-pager a sales rep had requested, a two-page draft appeared in about two minutes. It explained the feature in plain terms, made the business case, described what implementation involves, and ended with a more detailed appendix.

**What can Claude reach in Thanki's private channel?**
It reads anything she pastes or attaches and searches the Slack workspace and public documentation. Access is deliberately limited to the channels and documents granted to it, and Claude lets her know when it lacks access. She opens a separate thread for each request, and Claude updates a progress checklist while working in the background.

**How much effort did one employee say it replaced?**
Steph Soderborg of product strategy and operations estimated that compiling a weekly report of enterprise customer issues herself would have needed at least a week of full-time work, or would never have gotten done. Shaping the request for Claude took her a few minutes.